**Is Claude Fable 5.2 restricted to special partners, or can a regular business account use it?**

Any commercial customer can use it. Claude Fable 5.2, Claude Fable 5.1, and Claude Fable 5 are all open to commercial customers under the standard policies for Covered Models, which is Anthropic's designation for models whose capabilities warrant additional safeguards. The Claude Mythos models, such as Claude Mythos 5, are the ones limited to approved partners.

The standard policies include data retention. By default, prompts and model completions are kept for at least 30 days and then deleted automatically, unless they are subject to a safety investigation or Anthropic is legally required to keep them. These terms follow the model onto every platform that offers it, including Amazon Bedrock, Google Cloud Agent Platform, and Microsoft Foundry.